# Machine-to-machine sign-in for a Rust billing daemon

A utility company's billing daemon has no human user, only a client ID and a client secret issued by the corporate login server. It must trade those for a token before a gateway lets it reach Claude.

The Anthropic Rust SDK (beta) accepts an async token-fetching function through `credentials()`, and the `oauth2` crate's client-credentials exchange can run inside it after `cargo add anyhow oauth2`:

```rust
let http = reqwest::Client::builder()
    .redirect(redirect::Policy::none())
    .build()?;

let client = ClientBuilder::from_env()
    .base_url("https://gateway.example.com")
    .credentials(async move || {
        let request = oauth.exchange_client_credentials();
        let token = request.request_async(&http).await?;
        anyhow::Ok(AccessToken::new(token.access_token().secret()))
    })
    .build()?;
```

`oauth` is an `oauth2::basic::BasicClient` holding the ID, secret and token URL, and `reqwest` and `redirect` are imported from `oauth2::reqwest`. Keep `.redirect(redirect::Policy::none())` on the HTTP client: it turns redirects off, so the client secret is not forwarded to a different address.